Claude's inline visuals, drawn within a chat answer, help students with moving mechanisms and with passages that are hard to picture. A static diagram captures only one frame of a cycle, a cascade or an ordered sequence, so a student can ask Claude to show the mechanism step by step in interactive form. For text that describes a structure, sequence or shape, the student pastes the passage and Claude draws what the words refer to. The feature is in beta on all plans, on claude.ai web and the desktop apps, and not yet on mobile.